REVIEW.md in anthropics/anthropic-cli flags unescaped terminal output in the `ant` CLI as Important. The rule covers text from an agent session's events, an input file or any API field, not only a name, when it is printed to the terminal without one of these:

```
termsafe            (package)
render.Escape
timeline.Sanitize
%q
```

The file notes that escaping for display is not a runtime check of the value. Adding a file to `unescapedOutputFiles` in `internal/termsafe/termsafe_test.go` is reported as Important too.